Claude Mythos 5 pricing is quoted per MTok, meaning per million tokens: $10 for input and $50 for output. The Batch API takes 50% off each side, which works out to $5 per MTok of input and $25 per MTok of output. These rates apply to a model that only organizations verified through Anthropic's verification programs can use.